**Two orchestrator metrics added in Claude Code 2.1.328**

`claude_code_self_hosted_orchestrator_session_queue_wait_by_reason_seconds` was added to the self-hosted runner orchestrator's `/metrics` in Claude Code 2.1.328 (November 19, 2026), so that a re-opened session's wait could be told from a new session's. A second orchestrator metric from that release, `claude_code_self_hosted_orchestrator_sessions_given_up_total`, counts by cause how often Anthropic gave up starting a runner for a session.